`high` and `xhigh` effort show substantially more tool usage on Claude Opus 4.8 in agentic search and coding. Effort is the parameter that tunes intelligence against token spend, and increasing it is a useful way to lift tool usage, especially in knowledge work. The prompt offers a second route. If Claude Opus 4.8 is not using your web search tools, for instance, clearly describe why it should use them and how.